`config-guide` is one of two skills in the claude-tag-troubleshoot plugin for Claude Code. It is a reference for configuring @Claude, the agent that responds when tagged in a connected chat surface. Its topics are agents, agent scopes, identity profiles, presets, connections, rules, GitHub repos and custom instructions. The skill also contains the inheritance table and best practices.